The host start flow of the Zoom Meeting SDK React Native wrapper, as given by the Zoom plugin for Claude in Anthropic's knowledge-work-plugins repository, runs as follows:

```
initSDK(jwtToken)
startMeeting(zoomAccessToken=ZAK, meetingNumber)
```

Its first call, which passes the Meeting SDK JWT for SDK authorization, is shared with the participant join flow. The ZAK token, the token for starting a meeting as host, appears only in the host flow; a participant's second call is `joinMeeting(meetingNumber, password)`.